**Is it true our product team could change Zoom web chat targeting without us shipping new code each time?**

Yes, that is the stated goal of the web chat campaign launch scenario for Zoom Contact Center in the Zoom plugin, a partner-built plugin in Anthropic's knowledge-work-plugins repository: the product team controls targeting in admin without a code redeploy. The developer's side of the flow has four steps:

1. Add the campaign web tag script.
2. Wait for `zoomCampaignSdk:ready`.
3. Call `open/show/hide/close` programmatically as needed.
4. Listen for engagement events, for analytics and CRM writes.

Order matters between the middle steps, since the programmatic calls come after the wait for `zoomCampaignSdk:ready`.